When rootless Podman or Buildah fails inside the Claude Code sandbox on Linux or WSL2, user namespaces are only part of the reason, since the sandbox blocks these two tools in additional ways. For that reason `sandbox.allowNestedUserNamespaces`, which permits creating user namespaces and weakens Bash sandboxing, is the wrong fix for them. List the tool in `sandbox.excludedCommands` instead, which runs matching commands outside the sandbox.